**Stuck after a request is blocked by company policy**

Luca, a new hire, typed a request into Claude Code and received an error saying that his organization's policy blocked it. Unsure how to carry on, he was about to quit the program and start it again.

Two slash commands get him moving. Claude Code 2.1.325 (November 13, 2026) added a line under the error shown when an organization's policy blocks a request, and that line says how to continue. One option is to run `/rewind` and change the message. The other is to run `/clear`.

```
/rewind
```

Luca picks `/rewind` and rewrites the message that was blocked. Had he not wanted to edit the message, running `/clear` was the other route that the line under the error named.